**Q: how do i hook up clinicaltrials.gov to my own claude account**

Use the ClinicalTrials.gov connector, the integration that lets Claude search the NIH/NLM registry of more than 500,000 clinical trials. As an individual Claude user, you connect it like this:

1. Open Settings > Connectors.
2. Find "ClinicalTrials.gov".
3. Click "Connect".

Those steps are for individual users. An organization Owner adding the connector for a Team or Enterprise organization follows a separate path, which begins in Admin settings > Connectors and ends with "Add to your team".